**Decision guide: which tool reports or controls claude.ai project spend?**

Several tools touch project spend, and the right one depends on your organization type and on what you want to get out.

*Start with the organization type.* Reports by claude.ai project and project tag (a key and value label on a project, such as `cost_code` set to `CC-4410`) exist only for Claude Enterprise organizations. A Claude Console organization uses the Usage and Cost Analytics API to break cost down by workspace.

*Choose project and project tag reports in the Usage and Cost Analytics API* (beta, header `analytics-usage-cost-2026-08-24`) when any of these describes your job:

- Billing project work back to a cost center, a client-matter number, or some other code.
- Finding the most expensive projects.
- Pulling figures for a single project or a single code.
- Feeding per-project usage and cost into your own systems.

*Choose the spend by project or tag page in claude.ai* when you want totals or a CSV file and don't want to write code. It lives at `claude.ai/admin-settings/usage/projects` and covers only the periods that it offers.

*Include chat and session tags in the API report* when your totals need to count tags placed on chats and sessions, as the spend page's totals do. Project tag reports consider only the tags on the project itself, so a tagged chat outside any project shows no tag value in them.

*Choose the Spend Limits API* when the goal is a spend limit on each member.

For example, a finance analyst who needs a one-time CSV for a period the page offers can use the claude.ai page, while an engineer loading monthly cost per code into an internal ledger should use the API.